**Briefing: what IDC Quanta can reach and what it leaves alone**

*What it is.* IDC Quanta appears in the Claude marketplace on claude.com as a connector to IDC's research library. Once Claude is connected, IDC research and data can be built into answers, outputs and artefacts, and each figure is cited to its source.

*Scope of access.* The listing sets two boundaries. First, the connector retrieves only entitled IDC content, meaning content that the user has a right to access. Second, it leaves the user's account unchanged: nothing in the account is created, edited or deleted by IDC Quanta.

*Size of the tool set.* Claude works with the library through 24 tools. Their names sort into four families by prefix, namely `document-download`, `qda`, `search` and `techleader`. The families are uneven in size, with twelve `techleader` tools, seven `qda` tools, four `search` tools and a single `document-download` tool.

*Tools for finding and fetching documents.* Five of the 24 make up the search and document group:

```
search_search_documents
search_search_data_products
search_lookup_entities
search_get_full_document
document-download_search_download_document
```

Two of these names contain the word `search` twice, once as the prefix and once as the verb. The last name is the only one in the connector whose prefix contains a hyphen. All five fall under the same limits as the rest of IDC Quanta, which retrieves entitled IDC content and makes no changes to the account.